**The `/heapdump` command in Claude Code**

`/heapdump` helps you find what is holding memory in Claude Code. Run it when memory usage stays high after you have compacted the conversation with `/compact` and restarted Claude Code. The command is hidden from the command menu, so type it in full:

```
/heapdump
```

The `.heapsnapshot` file that it writes should not be shared or attached to a public issue.